The scores that control sequences earn in the screen are tabulated because Part 3 of `rubric.md` asks for them, and they are saved as `controls/reference-points.md`. Validation data for designs and controls can be joined to the design table `designs.csv` through the sequence, which serves as the key, with one row for each design and each control. The layout follows `references/dossier-template.md` in the binder-gauntlet skill. The Binder Gauntlet guide in anthropics/life-sciences lists the validation dossier and those rows as `dossier.md` and `dossier.csv`.